Priya is writing two MCP servers for her team, one in Python that connects to Jira and one in TypeScript that connects to Slack. She wants the project names to look familiar to anyone who finds them later. The MCP server best practices reference in the mcp-builder skill, part of Anthropic's anthropics/skills GitHub repository, gives a separate pattern for each language. A Python server takes the form `{service}_mcp`, all lowercase with underscores, so her Jira project becomes `jira_mcp`, alongside examples such as `slack_mcp` and `github_mcp`. A Node or TypeScript server takes the form `{service}-mcp-server`, lowercase with hyphens, so her Slack project becomes `slack-mcp-server`, matching `github-mcp-server`. In both patterns `{service}` is replaced by the name of the service being integrated.